**The `[listener:filename.ts]` notation**

`[listener:filename.ts]` is the markdown notation that Claude uses to refer to a newly created email listener in the email-agent demo of Anthropic's claude-agent-sdk-demos repository. The demo's listener-creator skill asks for it so the UI can easily parse and link the file. A bulleted list of what the listener will do follows it:

```markdown
Created listener: [listener:boss-urgent-watcher.ts]

This listener will:
- Monitor emails from boss@company.com
- Use AI to detect urgent emails (not just keywords)
- Send high-priority notifications for truly urgent emails
- Star emails that require immediate action
```